Searching the Python SDK for an "attach" method, a developer of a board game rules helper is looking in the wrong place. Pointing a Claude workspace at your own Amazon S3 bucket is a workspace update.

In Enterprise Frontier Safeguards (EFS, in beta), customer-owned storage holds a workspace's Sealed Safety Data in your bucket. The Admin API request is `POST /v1/organizations/workspaces/{workspace_id}`:

```python
client = anthropic.Anthropic()

workspace = client.beta.organization.workspaces.update(
    "wrkspc_01JwQvzr7rXLA5AGx3HKfFUJ",
    inference_data_privacy={
        "safeguards_storage": {
            "type": "external",
            "external_storage_id": "estrg_01SDCCSbTxrXDpWc1phhtcfK",
        },
        "human_review": {"type": "disabled"},
    },
    betas=["efs-2026-10-01"],
)

privacy = workspace.inference_data_privacy
if privacy and privacy.safeguards_storage:
    print(f"safeguards_storage: {privacy.safeguards_storage.type}")
```

The `human_review` entry is there because EFS needs Anthropic Human Review off. The printed value is the saved type, which doesn't prove that the attach has taken effect. Check first that the key belongs to the right organization, since the first successful attach ties the bucket to it, and that tie should be treated as permanent.